A SPIFFE workload's JWT-SVID token carries its SPIFFE ID in `sub` and the audience it asked for in `aud`, for example `https://api.anthropic.com`. An Anthropic federation rule for Claude API access matches on both claims. To match one ID exactly, or a prefix with a trailing `*`, use `subject_prefix` inside `match`; the URI is treated as plain opaque text. The requested audience goes in `audience`, also inside `match`. When neither an exact value nor a prefix expresses the pattern, write a `condition` in Common Expression Language (CEL).